`anthropic-user-profile-id` is the Claude API request header that holds a user profile's `uprof_` ID, and it goes on every request you make for that end customer. Your own customer ID doesn't belong in it. Read the value from your record of the signed-in end customer and never from anything their client sends, or one end customer could make requests under another's user profile. A single shared place, such as your gateway or API client wrapper, should set it.

```text
anthropic-user-profile-id: uprof_011CZkZCu8hGbp5mYRQgUmz9
```